The FINALIZE BRIEF of `/math-proof:siege`, a skill in the math-proof Claude Code plugin, specifies the judge sub-agent's reply, which must stay under 200 words. Its first line begins exactly "MAIN CLAIM: PROVED" or "MAIN CLAIM: NOT PROVED", followed on the same line by a dash and the main claim in one clause. The Status paragraph of `proof.md` comes next. PROVED here means that the document's main result, a proof or a disproof of that claim, is complete.